Sharing a Claude Code cloud session or Remote Control session discloses parts of the sharer's setup. Recipients see the names of the connectors Claude used during the session. They also see the names and descriptions of any connectors, skills and plugins that Claude looked up, because those lookups are part of the conversation's tool calls and results.